A newsletter that rounds up crowdfunding campaigns has `claude-sonnet-5-6` browse creators' sites. One site redirects to an address whose query string reads like an order to the assistant. The developer had been copying the browser's current address straight into the tab report.

With the Claude API's browser use tool (`browser_toolset_20260801`), that string would land in front of the model unchanged. The application describes open tabs in a `browser_state` block, and the API prints each tab's `url` verbatim in the text it builds for Claude. A page that controls its own address therefore has a channel for prompt injection, meaning hostile text posing as instructions.

The fix sits in the application: sanitize page-supplied URLs before filling `tabs`. The API's length and character checks are only a floor and do not replace that step.